**Four misconceptions about the Model Context Protocol**

The Model Context Protocol (MCP) is an open standard that lets language models reach external tools and data, which applications publish through MCP servers. The corrections below follow Anthropic's article "What is Model Context Protocol?" of October 31, 2025.

**"MCP only works with Claude."** It does not. MCP is an open-source protocol. Anthropic states that Claude pioneered its adoption, and that other AI providers have since taken up the same protocol, which lets anyone connect to the same ecosystem of servers.

**"Claude's connector list is the only place to find MCP servers."** Connectors are the pre-built MCP integrations offered in Claude. Outside of Claude, the open-source MCP Registry hosts an ecosystem of MCP servers.

**"You have to code to use MCP."** Coding is not needed for connectors, where the whole process is, in Anthropic's words, "Browse, install, authenticate." TypeScript or Python knowledge is required for building a custom MCP server. Anthropic describes that job as taking some work without being too complex for people who know either language, and it says the growing connector library covers most mainstream tools.

**"All MCP servers connect in the same way."** The transport differs by location. Remote servers rely on Server-sent events (SSE) and Streamable HTTP, which keep connections persistent. Local servers use Stdio transport, which adds minimal overhead.